A developer maintaining an invoice-processing service in Java reads that Claude API version `2026-10-21` exists and wants her service to use it. She has been taking small updates to Anthropic's Java client SDK all along and is puzzled that the default API version has not changed.

The explanation lies in how Anthropic ties SDK releases to API versions. Each major version of a client SDK sends one API version by default. Updates within the same major version therefore keep the same default. To move to a new API version such as `2026-10-21`, she upgrades to a new major version of the SDK, in her case the `com.anthropic:anthropic-java` package. The rule applies to Anthropic's client SDKs generally, so a colleague working in Python, Go or Ruby moves to a new API version the same way.